**Listing memory stores with the Anthropic Terraform provider**

The Anthropic Terraform provider manages an Anthropic organization and its Claude Managed Agents resources as code. It is in public beta, so breaking changes may require updates to a configuration, and its only official source address is `anthropics/anthropic`. Among its data sources is `anthropic_beta_bedrock_memory_stores`, which lists memory stores and returns them in a read-only attribute named `items`, an Attributes List.

Nothing in the data source's block is mandatory. It accepts six arguments, all optional: `betas`, `created_at_gte`, `created_at_lte`, `created_by_me`, `include_archived` and `max_items`. An empty block is therefore a complete configuration:

```hcl
data "anthropic_beta_bedrock_memory_stores" "all" {}
```

One of the six concerns the request header rather than the results. The `betas` argument, a List of String, holds values to send in the `anthropic-beta` header. They are sent in addition to `managed-agents-2026-04-01`, which is always sent, and in addition to the `betas` set on the provider itself.

Every entry in `items` describes one memory store through seven read-only attributes: `archived_at`, `created_at`, `created_by_me`, `id`, `name`, `resource_arn` and `updated_at`. The `name` attribute is the store's human-readable name. The `id` attribute is its unique ID, which has the form `memstore_...`, and it is the value used to attach the store to a session.